Keeping one matter's files apart from another's is the default once matter workspaces are turned on in Anthropic's claude-for-legal product-legal plugin: reading a different matter's files is forbidden unless `Cross-matter context` is `on`. Context and overrides come from the active matter's own `matter.md`, and results are saved under `~/.claude/plugins/config/claude-for-legal/product-legal/matters/<matter-slug>/`. The plugin's marketing-claims-review skill, which checks marketing copy for risky claims, gives Claude these instructions.